**Q: So once Claude has generated something with the Pega Blueprint connector, the application is built and running right there in the chat, correct?**

Not quite. What the Pega Blueprint connector gives you in Claude is an application design, which its Claude marketplace listing calls complete and build-ready. You can review that design conversationally, talking it over with Claude in the same chat where it was generated. The build is a later step that takes place elsewhere: the listing says the result can be carried into the Pega Platform for build. Review happens in the conversation, and building happens on the Pega Platform.